**Seeing people and companies in a team's network**

A team's network mapping can be reached from Claude through a listing in the Claude marketplace on claude.com. Among that listing's tools are `list_people_in_team_network` for people and `list_companies_in_team_network` for companies, together with `get_company_user_connections`. The listing that supplies these three tools is Harmonic, which also includes network connections in its company profiles.